Twelve years of firmware tooling sit in one repository at a smart-thermostat maker, far more text than a model can read in one context window. The lead engineer wants evidence from a similar job before choosing a setup.

Anthropic's internal defect-search benchmark is the closest measurement on Claude Platform, since it was designed for work larger than one context window. Its corpus holds about 22 million tokens drawn from 14 public Python package sources and split into 201 parts, with 130 defects planted in it. Grading is deterministic. Every configuration ran ten times on Claude Managed Agents, in October and November 2026.

Each result pairs two numbers: mean F1 (a score balancing defects found against false reports) and mean cost per run. The engineer can compare single models at different effort levels with orchestrator-and-subagent setups on both numbers, remembering that the corpus is Python only.